**Empty diff for a notebook in a Claude Code cloud session**

*Question:* Our repo uses `nbstripout` on notebooks. In a cloud session, Claude Code's diff view shows nothing for a notebook I'm looking at. Why is it blank?

*Answer:* The blank view comes from a change in Claude Code 2.1.348, released December 15, 2026. In sandboxed, cloud and Remote Control sessions, diff views were changed to show no content for files that the repository's own git filters change. Notebooks under `nbstripout` are one example, and the rule covers any file that such a filter alters. In those three kinds of session, an empty diff for a filtered file reflects this rule, so it doesn't tell you whether the file was edited.